A user interview can open with 5 minutes of building rapport and explaining the session, then spend 10 minutes on the participant's current workflow and 20 minutes exploring the specific topic. After that, 10 minutes go to showing concepts or prototypes, and the last 5 to checking for anything missed and giving thanks. Anthropic's Design plugin, in its user-research skill, calls these stages Warm-up, Context, Deep dive, Reaction and Wrap-up, and together they form its interview guide structure.